During live streams, a fitness platform shows instructors a mood meter built from chat messages. A home-made keyword list scores each message as happy or unhappy and misreads too many, and any replacement has to answer quickly.

This is the kind of job Haiku is meant for on the Claude API: a simple, speed-critical task such as positive/negative classification. `claude-haiku-5-5` costs $0.10 per 1M input tokens and $0.50 per 1M output tokens.

```python
result = client.messages.create(
    model="claude-haiku-5-5",
    max_tokens=1024,
    output_config={"effort": "low"},
    messages=[{"role": "user", "content": "Classify this as positive or negative: my legs are on fire, love it"}],
)
```

The Python call above covers the meter only. `claude-haiku-5-5` should be kept to tasks this simple. The platform's training-plan writer belongs on `claude-opus-5-6`, the default for most tasks, or on `claude-sonnet-5-6` for high-volume production use.